**I assumed that acknowledging a work item in my self-hosted environment marks it as running. Is it `active` right after the ack?**

No. The Claude API's Acknowledge Work endpoint (beta) moves the work item from `queued` to `starting`, not to `active`. A work item is a unit of work in a self-hosted environment, and the call `POST /v1/environments/{environment_id}/work/{work_id}/ack` does two things to it. It acknowledges receipt by changing the state to `starting`, and it removes the item from the queue. The value `active` is a separate state that a work item can hold. In normal use, the pre-built environment worker in the SDKs and CLI sends this acknowledgement for you.